Inside a business-analytics tool, people chat with Claude about their sales data. "Show that as a percentage" is easy; "explain why margins fell in the north" is not. The developer plans to jump to a bigger Claude model whenever a question like the second one arrives.

A better fit on the Claude API is to keep one model and change effort, the setting for how many tokens the model spends, using the per-message form. Per-message effort keeps the cached prefix, the already-cached start of the conversation. A model switch starts that cache over and, for many pairs of models, also drops the earlier model's thinking.

So routine turns run at a lower level and the margin question gets a higher one. Before building it, the developer checks the current per-message effort documentation for when a change takes effect and what restrictions apply.